**Comparing Claude Opus 5.6 with Claude Opus 5.5**

Teams that run Claude Opus 5.5 today and are weighing the newer model usually want a list of differences measured against the version they already know. Anthropic publishes that comparison with Claude Opus 5.5 as the starting point and Claude Opus 5.6 as the model being described. The page is titled "What's new in Claude Opus 5.6", and its address is https://platform.claude.com/docs/en/models/opus-5-6/whats-new-opus-5-6.